**Briefing: Super Teacher and Claude**

**The company.** Super Teacher is a small North American company, founded by Tim Novikoff, that runs an AI tutoring platform for elementary schools. The platform enables teachers to provide personalized instruction in classrooms, and it offers unlimited private tutoring at home for young students across the US.

**The role of Claude.** Super Teacher uses Claude, Anthropic's AI model, through the Claude Platform. Claude serves two purposes there: developing the tutoring platform and creating educational content for it.

**Reported results.** Anthropic's case study on Super Teacher, which does not name a Claude model version, gives these outcomes:

- The engineering and content teams became 2x more productive.
- Claude automated 80% of the initial development work for software components.
- Development time fell from weeks to hours for many of the company's projects.
- Super Teacher created and maintains over 1,000 lessons across dozens of subjects, from pre-K to 5th grade, while adhering to strict safety standards.

Two of these figures carry limits. The 80% figure covers initial development work on components, and the drop from weeks to hours is claimed for many projects, with no claim that it applies to all of them.

**Next steps stated in the case study.** Anthropic's case study said that Super Teacher was collaborating with Anthropic to transform how AI serves education. Novikoff said he looked forward to working with Anthropic to build an AI tutor that goes beyond generating headlines and delivers meaningful educational experiences that help every child succeed.